Some material matters to a Claude Agent SDK agent only now and then, such as a code review checklist that is needed when a pull request is being reviewed. Placing it in `CLAUDE.md` would load it every session. The alternative is a markdown file whose description the agent gets at startup and whose complete text is pulled in once it is relevant to the task. That kind of file, holding specialized knowledge or an invocable workflow, is a skill.